The visual QA checklist in the `pptx` skill of Anthropic's anthropics/skills repository lists defects for Claude to spot in slide images: overlapping elements, citations or footers colliding with content, gaps under 0.3", edge margins under 0.5", uneven gaps, misaligned columns, low-contrast text or icons, text boxes too narrow, template decoration mispositioned after a title wraps, a word or number broken across lines, and leftover placeholders. Slides of the same type should be compared with each other, not only each with itself.